The job-post-builder skill in Anthropic's Small Business plugin has a worked example in which Claude, having extracted the hiring details, confirms them and asks exactly one question before starting. The confirmation restates the role: a Senior PM on the payments team, USD 160–185k, remote-friendly NYC. The question follows: "do you have an existing job description or offer letter template I should use as the starting point, or should I build from scratch?"